**Combining conditions in Linear GraphQL filters**

*Q: If I put two fields side by side in one Linear filter object, both have to match, correct? And what if I want either one?*

Correct: top-level fields in a single filter object are implicitly AND'd in the Linear GraphQL API. For explicit boolean logic there are `{ and: [ {...}, {...} ] }` and `{ or: [ {...}, {...} ] }`, and `or` covers your either-one case. The linear-api skill's reference in the anthropics/claude-tag-plugins repository also shows that relation filters nest, so a condition can reach into a related object such as the team or the assignee:

```graphql
{ team: { key: { eq: "ENG" } } }
{ assignee: { email: { eq: "a@b.c" } } }
```